Calls that plugins make, and not only those the model sends, are tracked in Claude Code so that some other mod a person installed cannot carry them out early. The newest 256 per maker are recorded at the `agent.call` event and compared with the effects of all of the person's mods apart from the maker. An allow benefits the maker's calls and nobody else's, and a call issued through a tool's alias is kept until the person next prompts. This is how the sec-default mod treats `$.agent.call`.